`params.extra_field("new_parameter", true)` opens the complete forward-compatibility pattern of the Anthropic Rust SDK (beta), in which an untyped parameter goes out to the Claude API and an untyped field is read back:

```rust
let params = params.extra_field("new_parameter", true);
let message = client.messages().create(params).await?;
let fields = serde_json::to_value(&message)?;
println!("{}", fields["new_field"]);
```

The third line depends on the `serde_json` crate, which you install with `cargo add serde_json`. The last line prints null when the response contains no field called `new_field`.